# Code review: a Claude Code hook that protects `.env`

The change adds `.claude/hooks/protect-files.sh`, a script that Claude Code runs as a `PreToolUse` hook before the `Edit` and `Write` tools.

```bash
#!/bin/bash
INPUT=$(cat)
FILE_PATH=$(echo "$INPUT" | jq -er '.tool_input.file_path // ""') || { echo "Blocked: can't read hook input" >&2; exit 2; }
FILE_PATH="${FILE_PATH//\\//}"

PROTECTED_PATTERNS=(".env" "package-lock.json" ".git/")

for pattern in "${PROTECTED_PATTERNS[@]}"; do
  if [[ "$FILE_PATH" == *"$pattern"* ]]; then
    echo "Blocked: $FILE_PATH matches protected pattern '$pattern'" >&2
    exit 2
  fi
done

exit 0
```

**Input handling: approved.** Input that `jq` can't read leads to exit code 2, while a missing `file_path` turns into an empty string and the call is not blocked. The next line converts Windows backslashes so that the patterns match.

**Blocking: approved.** Exit code 2 stops the edit before it runs, and the message written to stderr reaches Claude as feedback, so it can adjust its approach.

**Registration: missing.** Add this to `.claude/settings.json`:

```json
{
  "hooks": {
    "PreToolUse": [
      {
        "matcher": "Edit|Write",
        "hooks": [
          {
            "type": "command",
            "command": "\"$CLAUDE_PROJECT_DIR\"/.claude/hooks/protect-files.sh"
          }
        ]
      }
    ]
  }
}
```

**Permissions: missing.** On macOS and Linux, Claude Code can run a hook script only if it is executable. Run `chmod +x .claude/hooks/protect-files.sh`.

**Scope: overstated.** The change description says that these files are now safe, but Claude can still modify them with shell commands. An `Edit` deny rule per path under `permissions.deny` in `.claude/settings.json` blocks some of those commands; `Edit(/.env)` is the rule for the project root's `.env`. Other ways of changing `.env` remain even then, so configure the sandbox to limit which files commands can write to.